After several rounds of fixing every failure she could read, the developer of a Claude-powered heating-repair quote drafter wonders whether the app improved or merely learned those cases. The eval hill-climbing workflow (`/claude-api hillclimb`) handles this with its default structure, a train/test split.

*Train* is the slice whose transcripts the analyzer, the step that proposes changes, reads each round. *Test* is every remaining case, and the analyzer never opens it. Both slices are scored every round. The test score picks the winning round and serves as the headline number, because the analyzer by design fixes the specific cases it sees.

She draws the split at random, stratified by `tags[0]`, and fixes it once. A small set or a cross-case metric such as ranking would call for no split at all.